**My understanding is that `talent-scan` in the claude-cookbooks chief of staff agent passes the work to another agent instead of doing it all in the main one. Have I got that right?**

That is correct. In the chief of staff agent example in Anthropic's `anthropics/claude-cookbooks` repository, the `talent-scan` command delegates to a subagent, meaning a helper agent that takes on a delegated task. The one it names is the recruiter subagent, and the first line of the prompt body makes the handoff:

```
Use the recruiter subagent to perform a talent market scan for: $ARGUMENTS
```

`$ARGUMENTS` is a placeholder that stands for the subject of the scan. No particular role is written into the file, so the placeholder is what tells the recruiter subagent what to scan for.